Attributing spend per user at a proxy behind the Claude apps gateway depends on that proxy knowing who is signed in. Claude Code 2.1.233, released on August 14, 2026, introduced a way to pass the signed-in user's identity along in headers. It applies to Anthropic upstreams, it is opt-in, and the gateway setting is named `forward_user_identity`.